Adspirer Ads & Performance Marketing Agent, a plugin on the Claude marketplace, groups its channel coverage by type of advertising in its listing. Search and shopping run on Google Ads and Bing Ads. Paid social covers Facebook Ads Manager, Instagram and TikTok. B2B (business-to-business) lead generation is on LinkedIn, and retail media spans Amazon PPC (pay-per-click) and Walmart Connect. ChatGPT Ads is also covered.